**Q: I've taken plenty of depositions. My understanding is that the litigation-legal deposition-prep skill sequences things so the helpful testimony gets locked in before the witness sees the damaging material. Right?**

That matches how the skill describes its purpose. The deposition-prep skill, part of Anthropic's litigation-legal plugin in the anthropics/claude-for-legal repository, calls a deposition outline a map with four stages. Background comes first. The second stage locks in the good facts, the third confronts the witness with the bad ones, and the last boxes the witness in on the theory of the case. In the skill's own shorthand, the route is "background → lock in the good facts → confront with the bad ones → box in on the theory." It builds that map from two inputs, the documents and the case theory.